**Q: Has anyone studied what Claude Code is worth to large companies, and who paid for the research?**

Yes. IDC produced a study called the IDC Business Value Solution Brief for Claude Code, and Anthropic sponsored it. Anthropic shared the findings on December 3, 2026, in an article titled "Understanding the business value of Claude Code." The study examined how four U.S. organizations use Claude Code, Anthropic's coding agent, across the software development life cycle (SDLC). It estimated the tool's impact in three areas: developer time savings, software delivery speed, and code modernization. Anthropic said it sponsored the work to better understand the impact of Claude Code for its enterprise customers.